**Output file of the Zoom plugin's RTMS audio recording example**

The audio recording example in the Zoom plugin's RTMS skill saves PCM audio to a file named after the stream. It reads `payload.rtms_stream_id` from the webhook payload into `streamId` and opens `recordings/${streamId}.pcm` with `fs.createWriteStream`. Audio is streamed into that file as it arrives through the `@zoom/rtms` client, and the `client.onLeave` callback closes it with `audioStream.end()`.

```javascript
const streamId = payload.rtms_stream_id;
const audioStream = fs.createWriteStream(`recordings/${streamId}.pcm`);

client.onLeave(() => {
  audioStream.end();
  console.log(`Recording saved: recordings/${streamId}.pcm`);
});
```